Deciding for yourself when a new release of the Anthropic Terraform provider enters your project comes down to committing the lock file. That control is useful because a minor version can include some backward-incompatible changes, and the provider's beta status means arguments and resource types can shift enough to need configuration edits. In general, the provider's releases otherwise keep to the conventions of Semantic Versioning 2.0.0.